An events planner, Oskar, is organizing a conference, a customer dinner and an office move. All his requests to Claude go into #general-ops in Slack, and answering "where are we on the conference?" means scrolling past catering quotes and desk layouts.

The convention that helps in Claude Tag, Claude in Slack, is one channel per project. Claude runs each task in its own thread, so a dedicated channel keeps a project's threads and its working context in one place. A glance at the channel then shows the project's state.

Oskar creates #conference, #customer-dinner and #office-move, adds Claude to each public channel with `/invite @Claude`, and starts every task where it belongs. This is one of three habits for keeping the review queue manageable, with batching reviews and marking finished threads with ✅. It matters because Claude runs as many threads as he starts, while he reviews them serially.